**Decision guide: does Blender MCP match what you need?**

Three questions help in judging the Blender plugin for Claude, and each can be answered from its marketplace listing.

**1. Do you want to reach Blender's Python API and documentation in everyday language?**
That is the purpose the plugin states. Its entry in the Claude marketplace, found at claude.com/marketplace/plugins/blender on claude.com, sums it up as a "natural language interface with the Python API and documentation." If working with that API through plain words is your goal, the description fits.

**2. Are you trying to find documentation or make sense of something complicated?**
The listing makes two claims here for Blender MCP, the name it uses for the product. By putting a natural language interface on Blender's Python API, Blender MCP is described as "improving access to documentation, and allowing users to explore and understand complex setups." Someone who needs to understand a complex setup, or who wants easier access to the documentation, has a need that the listing names directly.

**3. Are you ready to set up the required add-on?**
Using the Blender MCP Server depends on one. The listing states, "An add-on is required to use the MCP Server," and it points to instructions at https://lab.blender.org/mcp-server/#addon. Plan to follow those instructions, since the add-on is described as a requirement.

With three yes answers, the listing's "Add to Claude" link and the add-on instructions on lab.blender.org are the two places to go.